**What each chunking strategy suits**

Three chunking strategies (ways of splitting documents into pieces) fit different situations in a RAG (Retrieval Augmented Generation) pipeline built with the Claude API:

- **Structure-based**, which splits on headers and sections, gives the best results when you control document formatting, as with internal company reports.
- **Sentence-based**, which groups sentences, is a good middle ground for most text documents.
- **Size-based**, which cuts equal-length strings, is the most reliable fallback and works with any content type, including code.